**How to Bring a Unity App into a Zoom Video SDK Session**

This procedure follows the Unity Lifecycle Workflow document in the Video SDK skill of the Zoom plugin, a partner-built Claude plugin in the anthropics/knowledge-work-plugins GitHub repository. It covers the path from startup to a running session, and the steps go in the order given.

**Request a token from the backend.** This is the first action the Unity app takes. The SDK wrapper has not been initialized yet, and no session has been joined.

**Initialize the SDK wrapper and its event handlers.** The wrapper is the Unity-side component whose APIs the app will later use for local media. Initialize it first and then bind the SDK events. Both tasks are finished before the app attempts to join.

**Join the session.** The join uses two pieces of information: a topic/session name and a display identity.

**Control local media through the wrapper.** With the session joined, start and stop local media by calling the wrapper's APIs.

**Keep the scene up to date.** Apply participant updates and media updates to the Unity scene objects. This corresponds to the workflow's stages of mapping state to the Unity scene/UI and handling media and participant updates.

The workflow continues past this point to leaving the session and disposing of the wrapper and its resources.